A Claude Code session launched with `--permission-mode auto` can still open in `default` mode, and pressing `Shift+Tab` may never offer auto mode among the permission modes. The same fallback to `default` happens when a settings file or Claude Code's built-in default would have selected auto mode. All of this is the expected behavior when a settings file has the `disableAutoMode` key set, because that key takes auto mode out of the cycle and redirects every would-be auto mode start to `default`.